The publication policy in the clinical-trial-protocol skill, part of Anthropic's life-sciences repository, sets a target of 12 months from study completion for the primary manuscript. Secondary manuscripts cover exploratory analyses and subgroup analyses. The trial sponsor reviews manuscripts to ensure accuracy and protect confidential information, over a review period that the protocol fills in, with 30-60 days given as an example. The sponsor may request delays for patent filing or for confidentiality.